A native library hands a support-tools developer a pointer and a length, and his WinForms code needs those bytes as an ordinary .NET array. He also wonders who releases the original memory.

The buffer conversion pattern in the UI Integration Guide for Zoom Video SDK Windows, from the Zoom plugin in anthropics/knowledge-work-plugins, copies the data inside the C++/CLI wrapper:

```cpp
array<Byte>^ ReceiveData() {
    unsigned char* buffer = nullptr;
    int length = 0;

    m_pNative->receiveData(&buffer, &length);

    if (!buffer || length <= 0) return nullptr;

    array<Byte>^ result = gcnew array<Byte>(length);
    Marshal::Copy(IntPtr(buffer), result, 0, length);

    m_pNative->freeBuffer(buffer);  // SDK may require this
    return result;
}
```

If the buffer is null or the length is zero or less, the function returns `nullptr`. Otherwise it allocates `gcnew array<Byte>(length)` and fills it with `Marshal::Copy`. As for the original memory, the guide notes that the SDK may require the native buffer to be freed afterward, which the sample does with `freeBuffer`.